**Q: Code review turned up no history edits. Is there something to run as confirmation before going live on Claude Opus 5.6, and does it matter which model I point it at?**

Run the prefix check test, which catches edits to earlier turns that you missed. The prefix check is the API's verification that the `system` prompt, `tools`, and messages before a returned thinking block haven't changed. The model matters: the test should run on Claude Opus 5.6. If you're coming from Claude Opus 5.5, you can start there, but that run has two gaps. It doesn't cover progress updates (the `thinking` blocks holding text between tool calls), and it doesn't cover MCP tool lists. Follow it with a run on Claude Opus 5.6.